**`tools` edits involving the advisor**

`tools` lists the tools in a Claude API request, and three changes to the advisor tool (beta `advisor-tool-2026-03-01`, for consulting a second model) count as edits to it: removing the tool, changing its `model`, and changing its `caching`. Each of these invalidates the thinking blocks already in the conversation history, which can produce a 400 where the history-editing check is enforced. The safe practice is to set `caching` once and to reserve any change or removal of the advisor for new conversations.